A product owner at a tutoring service learns that Anthropic has flagged one of the messages in his organization for review. To judge it, he needs to see the actual exchange: what was sent and what came back.

In the beta Compliance API on the Claude platform, Get Review Item returns a message that Anthropic flagged for the organization to review, including its request and response:

```
GET /v1/compliance/review/items/{item_id}
```

He substitutes the item's ID for `{item_id}`. One condition affects how the call is made. If the message was recorded with a user profile, the request must carry that profile's ID in the `anthropic-user-profile-id` header. His engineer therefore checks whether a user profile was attached when the message was recorded and, if so, adds the header with that profile's ID before fetching the item.